Allowing another address range on a Claude Enterprise MCP tunnel proxy has one condition: the address that the MCP server's hostname resolves to must be legitimate. If you can't establish that, leave the allowed ranges alone. In either outcome, IP validation remains enabled. This decision comes up when the proxy's log shows `IP validation failed` for one of your servers.